**We have loads of Slack channels using Claude Tag, and new ones appear every week. Do I really have to list each agent in my verifier?**

Listing your agents' exact subjects is the strongest option, but when that isn't practical you can require your organization instead. There are two ways to write this check on the Claude Tag identity token. One is to require that the `sub` claim start with your **Subject prefix**, including the `/agent/` part:

```text
wimse://identity.anthropic.com/org/<your organization ID>/agent/
```

The other is to pin `iss` together with `tenant`, a claim that carries the same organization ID. Either version is the minimum check, and it's broad: it accepts every agent in your organization, including agents in channels created later.